**Design note: one result builder for direct and batched tool calls in the Claude API**

A Claude Messages API client that offers `batch_tool`, a meta-tool wrapping several invocations of its other tools, can receive a multi-tool turn in two shapes. The Claude Cookbook batch tool notebook (March 5, 2025, Python SDK, `get_weather` and `get_time` tools) handles both in one loop.

| Shape of Claude's reply | `tool_use` blocks | `tool_result` blocks to send |
|---|---|---|
| Direct parallel calls to `get_weather` and `get_time` | 2 | 2 |
| One `batch_tool` call wrapping both | 1 | 1 |

The count follows from how results are addressed. Each result is a block with `"type": "tool_result"`, the tool's output in `"content"`, and a `"tool_use_id"` copied from the `id` of the `tool_use` block it answers. A `batch_tool` call is one `tool_use` block, so the outputs of everything it wraps are returned in one result.

The difference between the shapes is kept inside a helper. Here `process_tool_call(name, input)` is the plain dispatcher that runs `get_weather` or `get_time`:

```python
import json

def process_tool_with_maybe_batch(tool_name, tool_input):
    if tool_name == "batch_tool":
        results = []
        for invocation in tool_input["invocations"]:
            results.append(
                process_tool_call(invocation["name"], json.loads(invocation["arguments"]))
            )
        return "\n".join(results)
    else:
        return process_tool_call(tool_name, tool_input)
```

For a batch, the helper parses each invocation's `arguments` string with `json.loads`, runs the named tool, and joins the outputs with newlines. Any other tool name passes straight to the dispatcher. The loop fills every result's content with `process_tool_with_maybe_batch(tool_call.name, tool_call.input)` and contains no branch of its own.

The batch tool is optional. If the model already returns every needed call in one turn, as `claude-sonnet-5-5` did in the notebook's recorded run, it is unnecessary.